Members of a pottery studio book kiln time under accounts that they made years ago. One member, already logged in, connects her Claude account from the settings page. Her Claude address differs from her studio address, so the site's usual search by email finds nothing and opens a second account.

Sign in with Claude, a beta service, treats this case separately from an ordinary sign-in. When a logged-in user adds Claude as a way to log in, the target account is known, so the email lookup in the final linking step is skipped. The back end takes `sub`, the ID token claim that stays the same for one person in one OAuth app, and stores it on that account. If some other account already has the `sub`, the site shows an error and links nothing.

Being logged in isn't enough by itself. The flow still needs a CSRF-protected `POST` form and session checks.